**`CLAUDE_CODE_PROXY_RESOLVES_HOSTS` and Monitor watches**

`CLAUDE_CODE_PROXY_RESOLVES_HOSTS`, when set to `1`, makes the proxy look up the hostname for a WebSocket watch run by Claude Code's Monitor tool. Use it when a watch behind a proxy fails with `could not resolve <host>`: restart Claude Code v2.1.319 or later with the value set. Claude Code doesn't check the address a proxy finds, so the watch can reach a private, link-local, or cloud-metadata address unless the proxy blocks it.